Lucas's Model Context Protocol (MCP) server already addresses everything it offers with repository-style URIs beginning `github://`. He wants to offer agent playbooks stored in those repositories too, and he would rather not maintain a second set of addresses for the same files.

SEP-2640, the MCP Skills Extension (created 2026-04-23, status Final), allows this. Servers SHOULD use `skill://` for skills (directories of agent instructions with a `SKILL.md`), but a server MAY serve them under another scheme native to its domain:

```
github://owner/repo/skills/refunds/SKILL.md
```

No scheme is privileged, so the structural constraints still apply. The skill path must end in the skill's name, `refunds` here, and `SKILL.md` must be explicit in the URI. The `skills/list` method, which every server declaring the extension implements, enumerates the server's skills whatever scheme they use, so Lucas's `github://` skills are listed like any others.